**Which skills ship with the MongoDB Atlas (Managed MCP) plugin?**

Eight skills are included in MongoDB Atlas (Managed MCP), a plugin in the Claude marketplace. Their names and subjects are:

- `mongodb`: the official skill for MongoDB and Atlas
- `mongodb-atlas-stream-processing`: Atlas Stream Processing workflows
- `mongodb-connection`: client connection configuration
- `mongodb-natural-language-querying`: read-only `find` queries or aggregation pipelines from natural language
- `mongodb-qe-size-estimation`: storage and memory impact of encrypting fields with Queryable Encryption
- `mongodb-query-optimizer`: query optimization and indexing
- `mongodb-schema-design`: schema patterns and anti-patterns
- `mongodb-search-and-ai`: full-text, semantic, and hybrid search

The plugin itself connects only to MongoDB Atlas clusters, through the Atlas Managed MCP Server.